**Legal says there are two separate things on our account: a Business Associate Agreement (BAA) with Anthropic, and an organization setting called HIPAA readiness. Which one matters for Enterprise Frontier Safeguards on Claude Platform on AWS?**

HIPAA readiness is the blocker. An organization that has it turned on can't get Enterprise Frontier Safeguards (EFS, in beta). The BAA is different: on Claude Platform on AWS, having one doesn't by itself keep you from using EFS.

Two cautions apply. EFS isn't a HIPAA-eligible service and your BAA doesn't cover it, so never send protected health information (PHI) to a workspace that uses EFS. And if your company has both a BAA and Legacy Zero Data Retention, use EFS in a new organization.